**Where artifact and file previews load from in Claude Desktop on 3P**

When a user of Claude Desktop on 3P (third-party mode) previews an artifact or a file, the preview loads from a server, and by default that server is www.claudeusercontent.com. To have previews come from a different server, an administrator supplies its HTTPS origin as a string in managed configuration. The setting appears in the app as "Artifact preview iframe origin", it is available from version 1.24012.0 onward, and its key is `userContentRendererUrl`.